An analytics lead is connecting Claude's sessions to BigQuery and stalls at the claude.ai form, unsure which credential type to pick and what to type for scopes. His team runs Claude Code's self-hosted Agent Proxy, whose secrets file has this entry for adding Google Cloud access tokens to requests:

```yaml
gcp-access:
  identity: gcp_access_token
  allowed_hosts: [storage.googleapis.com, bigquery.googleapis.com]
  scopes: [https://www.googleapis.com/auth/cloud-platform]
```

For a `gcp_access_token` entry, the credential type on the Claude Tag bundle's custom connector is **GCP workload identity access token**, in the **Self-hosted agent proxy** group. When the entry lists `scopes`, **OAuth scopes (optional)** takes only scopes from that list. An empty field is right only if the entry allows the default scope, `https://www.googleapis.com/auth/cloud-platform`. This entry lists that scope, so he can leave the field blank.